**Q: Newbie question: the little pop-up messages from my Claude Code mod vanish quickly, and when I fire two in a row I sometimes see just the second one. Can I control that?**

Those messages are toasts, shown with `$.ui.toast`. A toast stays for 4 seconds unless you pass `{ timeoutMs }`, so set that option when a message needs a different duration.

The missing first message is expected in the classic renderer. There, a mod's newer toast can take the place of its own older toast, whether the older one is already showing or still waiting to show. If the user must see both pieces of information, put them in a single toast instead of counting on two to appear one after the other.